Debugging a recurring agent that sometimes fails to start calls for the failed attempts and their explanations. With the Python SDK and a Claude Managed Agents (beta) scheduled deployment stored in `deployment`, filter its run records with `has_error=True`:

```python
for run in client.beta.deployment_runs.list(
    deployment_id=deployment.id,
    has_error=True,
):
    print(run.created_at, run.error.type, run.error.message)
```

Leave the filter out to get the whole history, and print `run.session_id or run.error.type` there so that successes and failures both display.